**Our backend is Ruby with some Rust. How do we run the worker for a self-hosted Claude Managed Agents environment?**

Run it in another language or use the CLI. The SDK worker helpers, `EnvironmentWorker` and the poller, ship only in the Python, TypeScript and Go SDKs. Ruby and Rust lack them, as do Java, PHP and C#. Either write the worker in one of the three supported languages or start the `ant` CLI worker:

```
ant beta:worker poll
```

The CLI worker doesn't mount memory stores, so choose an SDK worker if sessions need them. On Claude Models on Google Cloud (Anthropic managed), neither the helpers nor the CLI is supported, and you call the Environments Work endpoints directly.